The response's `content` array is the part of a Claude Messages API reply that gets reused on the next turn. It goes into `messages` unchanged as an `assistant` message, and a new `user` message follows it:

```json
[
  {"role": "user", "content": "Hello, Claude"},
  {"role": "assistant", "content": [{"type": "text", "text": "Hello!"}]},
  {"role": "user", "content": "Can you describe LLMs to me?"}
]
```

During tool use, any `thinking` and `tool_use` blocks in that array must be returned exactly as they arrived.